Looking up an Anthropic organization user by email address in Terraform is done with a String argument called `email`, which filters the results by user email. It is one of three optional arguments, alongside the Number `max_items` and the List of String `roles`. All three belong to `anthropic_organization_users`, a data source of the Anthropic Terraform provider, which is in public beta.

```hcl
data "anthropic_organization_users" "by_email" {
  email = "someone@example.com"
}
```